**Q: Backend service calls Claude and must get a response before a hard deadline. No human watching. Our median looks fine. What should I be measuring?**

Measure the whole call at a high percentile, and compare it against the deadline. That is the wait that usually matters for a machine caller with a deadline, and it is the default that the `/claude-api latency-optimize` workflow assumes for this kind of application.

The median (p50) describes only the middle request, with half of the requests slower than it, so it can look fine while the slow calls run past the deadline. The higher percentiles that the workflow offers are p90, the slowest 1 in 10, and p99, the slowest 1 in 100. Reliable p99 measurement needs many tasks.